Three identical lines appeared in the activity feed of a retail demand-planning app for one customer approval. The developer was puzzled, because his handler already discards any notification whose ID it has seen before.

The app offers Enterprise Frontier Safeguards (EFS) through Claude Platform and subscribes to the `user_profile.program_status_updated` webhook event. One change can produce several of these events, with different top-level `id` values, so an ID filter lets them all through. An event can also arrive with no visible change in `programs.efs` (`Programs.Efs` in C# and Go), the user profile field that holds the customer's EFS status.

The event says only that the status might have changed. For each one, the handler should retrieve the profile named in `data.user_profile_id` with `GET /v1/user_profiles/{id}`, compare `programs.efs` with the last stored copy, and write a feed entry only when the two differ.